While tidying her organization's list of trusted identity providers, an operations manager finds one labeled `test-2` that now serves production deployments. She tries to relabel it `github-actions` and gets HTTP 409 back.

The label is the `name` of a federation issuer, the Claude API's record of a trusted external OIDC provider. Setting `name` in a request to the Update Federation Issuer endpoint, `POST /v1/organizations/federation_issuers/{federation_issuer_id}`, replaces the issuer's slug identifier. A slug uses lowercase letters, digits and hyphens and runs from 1 to 255 characters. It must be unique within the organization, and a duplicate name returns 409, which means another issuer already has `github-actions`. She picks an unused name and resends it with her `org:admin` OAuth access token:

```json
{"name": "github-actions-prod"}
```